Implementers can plan on at least twelve months of Deprecated status before a Model Context Protocol (MCP) feature may leave the specification, unless an active security risk leads Core Maintainers to approve expedited removal, which still leaves at least ninety days. Once the period has run out, the first revision released as Current on or after that point is the earliest removal. The period itself is called the minimum deprecation window.